**Q: Our tool schemas come out of a generator that adds its own keywords. Safe to feed them to Claude Sonnet 5.6 as strict tools?**

Check the generator's output first. On Claude Sonnet 5.6 and Claude Opus 5.6, a schema for structured outputs or for a strict tool (`strict: true`) may contain only keywords that are part of JSON Schema. Anything else returns a 400, and `nullable` is one example of a keyword that triggers it. Remove such keywords before sending the request. While you're cleaning the payload, look for `speed: "fast"` as well. It is a 400 on both models unless the Fast Mode page lists it for the platform that you're calling.